**When a negative quantity is expected**

A minus sign on a quantity depends on which ERP a plant runs. NetSuite puts one on sales order and fulfilment lines. Infor M3 puts one only on demand in the material plan, leaving orders, deliveries and receipts positive. Because the two systems disagree, Claude for Manufacturing's `shared/erp-connectors.md` has the skills write down the M3 convention record type by record type, and the place for it is *Integrity checks* in `join-keys.md`.